A purchasing manager at a furniture maker depends on a privately held supplier of logistics software. Before renewing a long contract, she wonders whether that supplier is likely to be bought, to shut down or to cut staff, and roughly what the company is worth now.

Crunchbase MCP, Crunchbase's listing in the Claude marketplace, offers predictions aimed at questions like hers. Crunchbase describes them as forecasts of what a company is likely to do next, such as funding, acquisition, IPO (a first public share offering), growth, shutdown or headcount cuts. It also provides an estimated current valuation. She can ask about the supplier in plain English, since Crunchbase says no code or technical training is needed. The results are forecasts and an estimate rather than established facts, and Crunchbase says every prediction carries a confidence tier that lets companies be ranked by likelihood.